**When to stop retrying and contact the account team**

One hour is the cutoff. Once removal has started for a `draining` customer-owned Amazon S3 bucket in Enterprise Frontier Safeguards (EFS, in beta), you keep resending the Admin API delete for its External Storage, the record Anthropic has of the bucket. Success can be roughly 30 minutes away, so refusals within that window call for more retries. Past an hour of refusals, contact your Anthropic account team. A response meaning that nothing changed and that you should try again later arrives as a 503 error.